**Who fixes an MCP definition that the API won't accept?**

*TypeScript dev here. I figured `mcpTools()` normalizes names and schemas into whatever the API wants. True?*

That part falls to you. The Anthropic SDK's client-side MCP helpers (`mcpTools()` in TypeScript, `async_mcp_tool()` in Python, `mcp.NewBetaTools()` in Go) convert a server's tools into runnable tools for a self-hosted sandbox worker. They keep the server's names and descriptions, and most schemas go through unchanged.

Where a declaration breaks a Claude Managed Agents (beta) rule for custom tools, rename, trim, or inline it yourself. Typical cases are a name like `read` that matches a built-in tool, a name beyond 128 characters, an agent `tools` array above 256 entries, and a schema containing `$ref`.